`read_only` is a field on a Claude Tag Bundle credential, the secret that a Bundle holds for an outside service. It determines where the credential is edited. When `read_only` is true, the credential is changed in claude.ai rather than through the Claude API's beta Update Bundle Credential endpoint, `POST /v1/organizations/claude_tag/bundles/{bundle_id}/credentials/{credential_id}`.